"We barely call the API, so why is our chat feature short on capacity?" The question comes from a developer at a genealogy site. A handful of long Claude Managed Agents (beta) sessions work through family records, while the site's chat feature uses the Messages API in the same organization.

Two separate kinds of limits apply. Calls to the Managed Agents endpoints count against per-organization requests-per-minute (RPM) limits, for example 300 RPM for create operations on Agents, Sessions and Vaults. Those limits are separate from the Messages API token limits. Model inference inside a session, however, still draws from the organization's standard ITPM/OTPM limits (input and output tokens per minute).

A few sessions can therefore use very little of the RPM allowance while consuming many tokens. The developer should track both figures: endpoint requests per minute, and tokens per minute including what the sessions use.